**Python, Anthropic SDK. How do I tell a rate limit from a server fault when a Claude call fails?**

Catch `anthropic.APIStatusError` and inspect `status_code`. A failed Claude Messages API request comes back with an HTTP 4xx or 5xx status and error details about the processing failure. Status 429 means the rate limit was exceeded, and 500 means a server error:

```python
client = anthropic.Anthropic()

try:
    response = client.messages.create(
        model="claude-opus-5-6",
        max_tokens=1024,
        messages=[{"role": "user", "content": "Hello!"}],
    )
except anthropic.APIStatusError as e:
    match e.status_code:
        case 429:
            print("Rate limit exceeded")
        case 500:
            print("Server error")
```

These failures are separate from `stop_reason`, which is a field on successful responses that explains why generation ended.